**Changing the scope of an outside counsel status run**

Counsel sometimes need something other than the default batch of status emails to outside firms. To cover every active matter no matter how recently it was updated, they pass `--all`. For a one-off, ad-hoc request about a single matter, they name it with `--slug=[slug]`, as in `/oc-status --slug=foo`. To keep drafts out of Gmail even though the Gmail MCP integration is available, they add `--no-gmail`. These three options belong to the oc-status skill of the litigation-legal plugin in Anthropic's claude-for-legal repository.